A music school's lesson-scheduling agent won't save. The developer swapped in a Claude model released after the school's agent server was installed, and no session has even started yet, but the save is rejected:

```text
model is not supported
```

On a self-hosted Claude Managed Agents server whose `inference.provider` is `anthropic` (the Claude API) or `bedrock` (Amazon Bedrock), this error appears when an agent is saved and the server hasn't found the model that the agent names. These two providers usually need no setup for a newer model, because the server finds it in the provider's model list.

Two causes are worth checking. The server may be unable to read the list, in which case a model entry lets it use the model without the list. Or Amazon Bedrock may list the model under another ID, which calls for mapping the model ID. Changed settings need a server restart.